**Q: I told the ip-legal interview all about our headaches, like renewals catching us off guard. Does anything come of that once the profile is written?**

Those complaints shape the starter skills you're offered. The `cold-start-interview` skill in Anthropic's ip-legal plugin (claude-for-legal repository) tells Claude to propose them by pain point. If renewals sneak up on you, it offers the portfolio tracker to pull everything due in the next 90 days. Slow enforcement prompts the cease-and-desist skill, and messy open source prompts the OSS compliance skill. Claude is also told to show a summary of the profile, not the whole thing, and ask what it got wrong, and to offer a test clearance on a proposed mark.